**What would a well-commented config block look like in an Agent Skill script?**

*I keep writing comments that only repeat the variable name.*

Make the comment explain why the value was chosen. Anthropic's example for scripts bundled in an Agent Skill calls this self-documenting:

```python
# HTTP requests typically complete within 30 seconds
# Longer timeout accounts for slow connections
REQUEST_TIMEOUT = 30

# Three retries balances reliability versus speed
# Most intermittent failures resolve by the second retry
MAX_RETRIES = 3
```

The timeout of 30 is tied to how long HTTP requests typically take and to slow connections. The retry count of 3 names its trade-off, reliability versus speed, and notes when most intermittent failures clear. Each number carries its justification, unlike a magic number such as `TIMEOUT = 47` that arrives with no reason.